Claude Code v2.1.257 is the dividing line for how `claude -p --input-format stream-json` handles stdin that never contains a newline. Versions before it buffered such input with no limit, so memory use grew until the process crashed or was killed. From v2.1.257, a run that receives more than 268,435,456 characters without a newline prints `Error: stream-json input carried over 256M characters with no newline` to stderr and exits with code 1.